Volunteers for an amateur football league send in scores, and Claude enters them on the league's website. When a click on the score field errors out, the app logs it and carries on, so the digits get typed into whatever else has focus.

The browser use tool (`browser_toolset_20260801`) has a halt rule for this case. The failed call is answered with `is_error: true` and a text description of the problem. Every later block in that turn is left unrun, because Claude planned those steps assuming the earlier ones worked. Each skipped block still gets a result, with this exact text:

```json
{
  "type": "tool_result",
  "tool_use_id": "toolu_01Ez4kLb1nQ2vXo8sJ9pWm3c",
  "toolset_name": "browser",
  "content": "Not executed: an earlier action in this turn failed.",
  "is_error": true
}
```

Omitting those results is not an option, since the Claude API rejects a request that leaves any call unanswered.